**Q: How do I disable Claude's memory org-wide in Claude Desktop on 3P? One config key, ideally.**

Add the entry `mcp__memory` to the `disabledBuiltinTools` configuration key. That switches off memory, the short Markdown notes in which Claude records a user's working preferences, project context, and corrections, for everyone in your Claude Desktop on third-party (3P) deployment.

Check your app versions before you rely on it. The entry works in Claude Desktop 19.9903.0 or later. A device on an earlier version leaves memory on even when the entry is present, so those devices need an update before the setting does anything for them.